Hana automates deployments for a retail app. Her pipeline has a service account in the company's Anthropic organization, and she wants her Go setup program to attach it to the production workspace and then list which service accounts that workspace holds.

The Anthropic Go SDK provides `client.Organization.Workspaces.ServiceAccounts` for this, separate from the `Members` service that addresses users. `Add` takes the workspace ID string and an `anthropic.OrganizationWorkspaceServiceAccountAddParams` body, sends POST /v1/organizations/workspaces/{workspace_id}/service_accounts, and returns `*anthropic.ServiceAccountWorkspaceMember`. `List` takes the workspace ID and an `anthropic.OrganizationWorkspaceServiceAccountListParams` query, sends GET to the same path, and returns `*pagination.PageCursor[anthropic.ServiceAccountWorkspaceMember]`.

```go
var body anthropic.OrganizationWorkspaceServiceAccountAddParams // populate before calling
added, err := client.Organization.Workspaces.ServiceAccounts.Add(ctx, workspaceID, body)
if err != nil {
	return err
}

accounts, err := client.Organization.Workspaces.ServiceAccounts.List(
	ctx, workspaceID, anthropic.OrganizationWorkspaceServiceAccountListParams{})
```